On a Claude Desktop deployment that routes requests through an LLM gateway, the model provider behind the gateway can look at an action Claude wants to take and decide whether it is too risky to run. Each such decision is called a verdict. This provider review is the default safety check for Auto mode on a gateway deployment, and actions that the check considers risky are blocked.